**I inherited an invite script from another company's Claude Enterprise setup. Anything to check about our SSO configuration before I adopt it?**

Find out whether your identity provider creates users automatically. If it does, through either JIT (just-in-time) provisioning or SCIM, your organization cannot create invites through the Admin API, and a script built on `POST /v1/organizations/invites` has no use for you. The restriction depends on how the organization provisions people, so a key with `write:members` and `write:rbac_groups` doesn't get around it. Both mechanisms count equally: JIT without SCIM blocks API invites just as SCIM does. Ask whoever administers the identity provider which mode your Claude Enterprise organization uses before you wire the script in.